A seller of insulated water bottles uploads one product shot and asks Claude for a creator-style video. He expects rendering to start right away, but Claude stops first.

Rule 11 of the QuickDesign CLI skill says a product photo alone is not enough for a UGC video. Seedance 2.0 R2V, the reference-to-video model the skill uses by default, needs anchored references for three things: the product, the avatar or creator (face, build, vibe), and the scene or location, such as a kitchen, bathroom, gym or sidewalk. According to the skill, when the avatar is described only in prose, Seedance 2.0 R2V hallucinates a generic-looking person, usually a synthetic-feeling Caucasian woman in her 20s, and the scene reads as stock B-roll instead of the brand's world. Claude therefore audits the supplied media before generating anything.